**Two sources for `review-crew / people`: GitHub Actions or your own App**

The pull request review crew (`pr-review-crew` in Anthropic's claude-quickstarts repository) can enforce human review through a required check, `review-crew / people`. Only apps can create or edit check runs on GitHub, so the choice of app determines who can set it.

| | GitHub Actions as source | Hard gate (`gate.yml`) |
| :- | :- | :- |
| Who sets the check | The GitHub Actions app, shared by every workflow in the repository | Your own installed GitHub App |
| Required check | Required with GitHub Actions as source | Pinned to your App |
| App permissions | No App of your own | Checks write, pull requests read |
| Gate setting | None | `gate = "app"` under `[review]` |
| Branches up to date | Required | Still required, as the App counts from the same changed-file list |

**With GitHub Actions**, the check stops honest mistakes only. Push access to any branch is enough to add a workflow that sets the check on any pull request, and a fork's runs can set it on the fork's commits. When GitHub's own approval count is 0, deliberate evasion of review is possible.

**With the hard gate**, the App's id and key are the secrets `CREW_APP_ID` and `CREW_APP_KEY`, held in the environment `crew-gate`, which is limited to the default branch. The slug goes in the variable `CREW_APP_SLUG`. A brief timing gap remains: gate runs for the same head can overlap, and the last to post wins. During the seconds between reading approvals and posting, a dismissed approval can be counted until the next review event, or a waiting state can arrive after the result, until the following event corrects it.